**Gate 3 in rfq-to-quote shows the same thing however the geometry was obtained, right?**

Not entirely. Claude for Manufacturing's rfq-to-quote skill adds disclosures at the Gate 3 estimator review that depend on the geometry path.

Path B adapts a different prior part's model. It shows that model and its version, each parameter from → to with its drawing view and zone, and that the prior model's version did not move. If it fell back to C2 (built from the drawing), it shows the fallback and its reason.

Path A builds from text alone. It shows that every dimension is `from_text` and that the line is a ROM (rough order of magnitude) only.

Path C1 reads a STEP file with no drawing. It shows that the STEP import is unverified and lists every feature as a reading to confirm.